**Q: New to this. Once I have a Claude Tag bundle, what else hanging off it can I manage from Rust?**

Five things. In the Anthropic Rust SDK, a Claude Tag bundle has five sub-resources, all in beta and all reached by chaining onto `client.beta().organization().claude_tag().bundles()`: `plugins()`, `repositories()`, `credentials()`, `domains()` and `targets()`. Each one maps to a path under `/v1/organizations/claude_tag/bundles/{bundle_id}/`, so every request is scoped to one bundle. Listing a bundle's domains, for instance, sends `GET /v1/organizations/claude_tag/bundles/{bundle_id}/domains`:

```rust
// params: DomainListParams
client.beta().organization().claude_tag().bundles().domains().list(params).await
```